**Q: Surely a 3-sigma reading is rare enough to mean a real incident. Why does the AI-native SDLC playbook still restrict what Claude can do at that level?**

Because noise alone trips 3σ about once a month. The monitoring loop in Claude Academy's playbook takes hourly readings, 720 a month. If a steady metric follows a bell curve, chance produces these rates:

- Above 1σ (the mean plus one standard deviation): about one reading in six, roughly four a day.
- Above 2σ: one in 44, or 16 a month.
- Above 3σ: one in 740, or one a month.

Those numbers explain the tiers. The 1σ tier only logs, and even at 3σ Claude is held to gated routes: opening a PR into the review gate or triggering a pre-approved runbook.